**Q: Enabled dynamic workflows on my Claude Managed Agents agent. What kicks off a run, and how do I watch it?**

The agent starts it, and no API call does. With `"workflows": {"type": "enabled"}` in a `multiagent_20261001` block (Managed Agents beta, not accepted on Amazon Bedrock), the agent starts a workflow run when its `system` prompt says the task calls for one. Good candidates are work with many pieces, work that can go in parallel, and a long task that should finish sooner. A user can also ask for a run in a `user.message`.

A run is the server's background execution of a workflow, a program the agent writes that runs many agents in phases. To monitor it, follow the run phase by phase. Each of its threads is also readable when you need to see what one agent did.